Someone learning to cook at fifty has a cutting board full of onions and carrots and no idea whether the pieces are good enough to move on. There is nobody in the kitchen to ask.

Gambit Robotics' AI kitchen device offers a way to check. Anthropic's case study says users can show prep work to the device, such as chopped vegetables, and Claude evaluates whether they are ready for the next step. The device has an RGB camera among its sensors, along with a thermal camera, a microphone and a speaker. For a beginner who keeps using it, there is a second feature: over time, the system personalizes recipes to how that user actually cooks.